A game studio labels player bug reports with Claude, with reasoning skipped for speed. Its new publisher hosts on Google Cloud, a porting partner uses AWS, and the lead engineer asks whether the setting is available on each.

Turning off thinking is stable on the Claude API, Claude Platform on AWS, Amazon Bedrock, Amazon Bedrock (bedrock-runtime), Microsoft Foundry, and Claude Models on Google Cloud, both Anthropic managed and Google managed. The same model rules hold on all of them: Claude Sonnet 5.5 takes `between_tools`, and Claude Haiku 5.5 and Claude Opus 5 take `disabled`, at `high` effort or lower. The value goes in `thinking.type` on a Messages API request; Managed Agents keeps thinking always on.

The feature is also eligible for zero data retention (ZDR), although restrictions apply to Covered Models.